**Q: We have Enterprise Data Controls. I assumed that being approved for Access Transparency means it's already running. Right?**

No, approval and activation are separate. Access Transparency, Anthropic's record of human access to your covered content by its personnel, isn't switched on by the approval alone.

What Enterprise Data Controls gives you here is the approval itself, which you need before attaching a customer-managed encryption key (CMEK). Enterprise Frontier Safeguards includes the same approval. An organization with neither offering gets it by asking its Anthropic account representative.

In your case, no separate approval request is needed before attaching a key. You should still turn on the Compliance API first, since Anthropic can refuse the attachment unless both the approval and the Compliance API are in place.